**Q: Keyword Research for Etsy is just a connector, right? No skills?**

It has both. The Keyword Research for Etsy plugin in the Claude marketplace includes one connector, Makebox, which connects to mcp.makebox.ai, along with five skills. The skills are `compare-keywords`, `find-keywords`, `keep-keyword-list`, `learn-from-top-listings` and `niche-report`. Each covers a different part of Etsy research: `compare-keywords` weighs a list of tags or keywords, `find-keywords` suggests keywords and tag ideas for a product, `keep-keyword-list` manages the seller's own keyword list in MakeBox, `learn-from-top-listings` looks at the top listings for a search phrase, and `niche-report` studies a product niche.